**`tenant_usage_keys_unavailable` (403)**

`tenant_usage_keys_unavailable` is a 403 error code on requests sent with a Claude for Government tenant usage key, the beta key that reads usage and estimated cost across organizations through the Analytics API. It means that Anthropic has turned these keys off for the tenant, and the administrator should contact their Anthropic representative. It differs from the 400 code `tenant_usage_keys_disabled`, which an administrator fixes by turning on the **Tenant usage keys** setting.